Fast and slow tools can share one agent on the Claude Messages API without the slow one blocking the rest. A quick tool returns its final result immediately, mid-test-run included. The slow `run_tests` tool is started and acknowledged immediately with a running result (`status: "running"`). Outcomes of earlier slow calls that have become ready join whichever message answers the current calls. This is the behavior of Anthropic's example Python loop, which is derived from the program in the docs tutorial "Build an async tool loop".